**If risk detection auto-pauses an agent in self-hosted Claude Managed Agents, it's basically a freeze, right? I hit resume and everything is where I left it?**

No, a pause is more destructive than the word suggests. When risk detection's **Auto-pause** option pauses an agent, three things happen:

- Every running session of that agent is stopped.
- New sessions are blocked.
- The sandboxes of all the agent's sessions are ended.

The third effect covers all of the agent's sessions, not only the ones that were running. An administrator can click **Resume** on the agent's page, but resuming doesn't bring the sandboxes back. Take that loss into account before you turn on **Auto-pause** under **More actions** on the **Risk detection** page.